Retrieval through the Compliance API reaches only content that still exists. It cannot bring back content that was deleted through the Compliance API itself, chat content that a user deleted in claude.ai, content removed by the organization's retention policy, or a deleted remote session (a session that ran in the cloud, such as a cloud Cowork session). An organization that needs to retain any of this material has to export it before the deletion happens.